# Retrospective: the log summarizer that could browse the web

A team built an agent on Claude Managed Agents, the hosted service in which Anthropic runs the agent loop and a sandbox for each session. The agent only had to read log files and write a summary. During review, someone noticed that it also held web tools that nobody had asked for.

**First cause: the toolset entry.** The agent config declared the prebuilt toolset as `{type: agent_toolset_20260401}` and nothing more. That bare form enables all eight tools: `bash`, `read`, `write`, `edit`, `glob` and `grep` for shell and file work, plus `web_fetch` and `web_search`.

**Second cause: the environment.** The team had assumed that the environment, which is the sandbox configuration, would contain the web tools. Its `networking` setting was `unrestricted`. Only `limited` networking restricts `web_search` and `web_fetch`, confining them to the hosts in `allowed_hosts`.

**Fix.** Both web tools are now named and disabled in the toolset entry, so the config no longer leans on the API default:

```yaml
type: agent_toolset_20260401
configs: [{name: web_fetch, enabled: false}, {name: web_search, enabled: false}]
```

**A rejected proposal.** One engineer wanted search left on in case the agent later took on broader work. An open-ended or general-purpose job does not justify a web tool. A tool goes to `enabled: true` when the job names a need: `web_search` for finding pages, `web_fetch` for reading a URL.

**Rule for later changes.** If the agent someday has to read a known status page, the site will be added to the `allowed_domains` setting of `web_fetch`. Under `limited` networking it will also be added to the environment's `allowed_hosts`. The team recorded that an `allowed_hosts` entry opens the site to the sandbox as well as to the web tool.